**Got an `estrg_` ID, bucket activated. Working Python for the attach, beta name included?**

Update the workspace with the beta `efs-2026-10-01`. The Python SDK call below sends `POST /v1/organizations/workspaces/{workspace_id}` to the Admin API for Enterprise Frontier Safeguards (EFS, in beta):

```python
import anthropic

client = anthropic.Anthropic()

workspace = client.beta.organization.workspaces.update(
    "wrkspc_01AbCdEfGhJkLmNpQrStUvWx",
    inference_data_privacy={
        "safeguards_storage": {
            "type": "external",
            "external_storage_id": "estrg_01SDCCSbTxrXDpWc1phhtcfK",
        },
        "human_review": {"type": "disabled"},
    },
    betas=["efs-2026-10-01"],
)

privacy = workspace.inference_data_privacy
if privacy and privacy.safeguards_storage:
    print(privacy.safeguards_storage.type)
```

The `estrg_` value identifies your External Storage, Anthropic's record of your Google Cloud Storage bucket. Keep the `human_review` line, since attaching alone leaves Anthropic Human Review on. The `if` checks that `inference_data_privacy` and `safeguards_storage` are both set before reading the type. After the first successful attach, the External Storage can't be deleted.